Deciding how work would be divided between established IT teams and a newly created AI Center of Excellence came first, ahead of any product, in the AI program at Cox Communications. A high-level, directional hub-and-spoke arrangement was not enough; the plan had to be specific almost to the task level across the AI product development life cycle. That view came from Katherine Mohrig, Accenture's lead on the Cox engagement, as quoted in the Claude customer case study of June 29, 2026.